Work that lives somewhere other than the default branch needs one extra setting in Claude Managed Agents (beta), because a mounted repository is checked out at its default branch unless told otherwise. You can name a branch, using an object shaped like `{"type": "branch", "name": "main"}`, or point at an exact commit with `{"type": "commit", "sha": "..."}`. Either object goes in the `checkout` field of the session's `github_repository` resource.